Looking for a place to put `budget_tokens` in an agent's configuration leads nowhere, because Claude Platform accepts a thinking budget only on Messages API requests, as part of the deprecated extended thinking feature. An agent running a Claude 4.5 model in Managed Agents already thinks under a fixed, unchangeable budget that the service applies, while agents on newer models get adaptive thinking. What a Managed Agents developer sets instead, on the agent's model, is effort.